**Decision guide: Vertex AI, Foundry or a gateway for the commerce-agents SDK runtimes**

In Anthropic's `commerce-agents` repository, choosing a platform for the Agent SDK runtimes means choosing environment variables. These runtimes build no HTTP client; `claude-agent-sdk` starts the Claude Code CLI, which reads its environment to select the platform. AWS Bedrock is selected in the same way. The three cases below cover the other targets.

**If the deployment is on GCP Vertex AI,** turn it on with `CLAUDE_CODE_USE_VERTEX=1` and supply both `ANTHROPIC_VERTEX_PROJECT_ID` and `CLOUD_ML_REGION`. Authentication uses Application Default Credentials. Models keep their first-party ids, with an `@` placed before a date. `ANTHROPIC_VERTEX_BASE_URL` is optional.

**If the deployment is on Microsoft Foundry,** set `CLAUDE_CODE_USE_FOUNDRY=1` and one of `ANTHROPIC_FOUNDRY_RESOURCE` or `ANTHROPIC_FOUNDRY_BASE_URL`. There are two ways to authenticate: `ANTHROPIC_FOUNDRY_API_KEY`, or Entra ID via the Azure default chain. Models are named by deployment name, and the optional `ANTHROPIC_DEFAULT_SONNET_MODEL` and `ANTHROPIC_DEFAULT_OPUS_MODEL` fix which deployments the CLI uses for its Sonnet and Opus calls.

**If traffic goes through an in-house gateway,** the only required variable is `ANTHROPIC_BASE_URL`. Either `ANTHROPIC_AUTH_TOKEN` or `ANTHROPIC_API_KEY` provides the credential. First-party model ids apply, and `ANTHROPIC_CUSTOM_HEADERS` is optional.

Model naming is the setting to recheck when moving among the three. Vertex AI and the gateway both use first-party ids, with the `@` form for dates on Vertex AI, while Foundry replaces them with deployment names.